Two founders of a manuscript-editing tool want to run the same chapter through several generations of the Fable and Mythos models and compare the notes. They buy Claude through Google Cloud and need to know which versions can go in their comparison script.

Claude Models on Google Cloud (Anthropic managed) offers three versions of each family:

| Version | Claude Fable | Claude Mythos (limited availability) |
| --- | --- | --- |
| 5.2 | `claude-fable-5-2` | `claude-mythos-5-2` |
| 5.1 | `claude-fable-5-1` | `claude-mythos-5-1` |
| 5 | `claude-fable-5` | `claude-mythos-5` |

Each ID is the same one that the Claude API uses, and it goes in the request's `model` field. All three Claude Mythos versions are in limited availability. The script should be ready for a 404 `not_found_error`, which is the response to any model that the founders' Anthropic organization doesn't have access to.